**Our system prompt has no timestamps or user data in it, yet we still miss the cache. What mistakes in how we build the prompt and tools could cause that?**

The commerce-prompt-caching skill in Anthropic's commerce-builder plugin lists three construction mistakes that break a hit. One is iterating a set or dict into prompt text or a schema without sorting it first. Another is deciding `tools[]` membership per request, which happens when a flag is read on each request instead of once at construction. The third is rebuilding the static text or the tool list inside the turn instead of in the constructor.

The reference agents in anthropics/commerce-agents avoid these: `ShoppingAgent.__init__` and `MerchantAgent.__init__` build the static text and `_tools` once per process, and `build_tools` sorts the `load_skill` enum.